Dana handles accounts at a small robotics startup whose engineers use Claude Code through the company's Claude Console organization. The startup has no Team or Enterprise plan. Every few weeks she messages the CTO to ask how much the coding tool is being used, assuming that only an administrator can find out.

She can check for herself. In the API Console, also called the Claude Console, Claude Code usage analytics are open to three roles: Admin, Billing and Developer. Dana has the Billing role, so she qualifies, and so does any engineer with the Developer role. The path has two steps:

1. Log in to the Claude Console account at platform.claude.com.
2. Go to the Claude Code page at platform.claude.com/claude-code.

These analytics show how the organization uses Claude Code, including productivity metrics and adoption patterns.